**If our pipeline forgets to bump the version number, the upload gets rejected as a duplicate, right?**

It doesn't. The Claude Enterprise Plugins API never refuses an upload because of the declared `version`, and the `manifest_version` field that reports it is not unique, so two versions of a plugin can show the same value. Each version has its own ID, prefixed `pluginver_`.

`manifest_version` is the declared `version` minus one leading `v` or `V`: `"v1.4.0"` reads `"1.4.0"`. It is `null` when no version was declared or recorded, when the remainder doesn't start with a digit (`"latest"`), when it exceeds 64 characters, or when it uses characters other than ASCII letters, digits, `.`, `+`, and `-`.